**Paycor WISE Assistant: an overview of the Claude plugin**

Paycor WISE Assistant is a plugin in the Claude plugin marketplace on claude.com. It takes WISE Assistant, the AI-powered assistant from Paycor, and makes it available inside Claude. The marketplace listing names three kinds of help that the assistant offers its users: completing common Paycor workflow tasks, finding workforce insights, and answering HR and payroll questions.

The plugin is made up of skills. Each skill is a named component with a description that says when it should be used. Three are included:

- `ask-wise`
- `send-excel-data-to-wise`
- `upload-to-wise`

Questions belong to the first of these. The description of `ask-wise` covers five subject areas: HR, payroll, benefits, time and employee data. It also sets a condition, which is that the question should be answered from the user's own Paycor data. The subject matter and the origin of the answer therefore both count when deciding whether the skill applies.

Two sample requests in the listing show how such a question can be phrased. In one, the user names the assistant directly and says "ask WISE". In the other, the user asks to check a PTO (paid time off) balance without naming the assistant at all. Both requests are given as cases for `ask-wise`, so a user does not have to mention WISE by name for the skill to be the intended one.